**RSVPify in the Claude Marketplace: An Overview**

RSVPify is an event operations product with a listing in the Claude marketplace at claude.com/marketplace/plugins/rsvpify. The listing carries the line "Run your event operations in RSVPify, end-to-end" and an "Add to Claude" option. What it offers is a connector, a link through which Claude acts in RSVPify on a user's request.

In RSVPify's own description, the product is an event operations platform built for organizers who need simplicity, speed and powerful automation across the entire event lifecycle. The company says the platform runs from online invitations and registration through ticketing and check-in, and that it handles events ranging from intimate gatherings to large-scale enterprise programs.

Six kinds of work are named for the connector, all done without leaving the conversation with Claude:

- building event websites
- creating registration forms
- managing guests
- seating guests
- sending campaigns
- generating reports

The listing measures the connector's reach against Cue, the assistant inside the RSVPify app. It states that every action Cue can take is also available through the connector, and it gives this as the reason Claude can drive an event program end-to-end. By the listing's account, then, an organizer can request from Claude any action that Cue could take inside the app.